**Q: In Claude Code's auto mode, can I write a rule that nothing can get around? I want certain actions refused even when the user clearly asks for them or an allow exception matches.**

Yes. Claude Code 2.1.136, released May 8, 2026, added `settings.autoMode.hard_deny` for this purpose. Auto mode uses a classifier to evaluate actions, and rules placed in `hard_deny` are classifier rules that block unconditionally. The user's intent doesn't change the outcome, and neither do allow exceptions. Because the block has no such escape, put a rule there only when the action should never go through. Run `claude --version` to confirm that you have 2.1.136 or later.